**Q: We left `--server-auto-mode-lists` at its default, `no-allow`. So nothing from the server can loosen auto mode on our Claude Code self-hosted runners, right?**

Not quite. The flag picks which auto mode classifier rule lists from Anthropic's control plane reach your sessions. `no-allow` applies `environment` and `soft_deny` and withholds `allow`, the exceptions to `soft_deny` blocks. An `environment` entry can still make the classifier permit more, so some loosening remains possible.

To exclude every loosening from these lists, choose `none`, which applies no list. The cost is that the `soft_deny` restrictions are dropped too. The third value, `all`, applies all three lists.

The flag needs Claude Code v2.1.295 or later, and an invalid value stops the runner at startup. Self-hosted environments are a public beta on Team and Enterprise plans.